Oleg's data-cleaning agent summarizes and rewrites its own message history before every request to keep the context short. The requests are smaller, but little of the conversation is being read from cache.

This habit, called compacting, conflicts with prompt caching on the Claude API when it happens on every turn. Prompt caching reuses a prefix only while it stays unchanged, and rewriting history invalidates the cache from the point of the rewrite forward. Compacting each turn means that invalidation repeats each turn.

Oleg should prune previous messages infrequently instead, leaving earlier turns as sent between prunes so they can be read from cache. A second consequence applies to some models: if the model runs a preserved thinking check, rewriting history also invalidates every later thinking block.